Students using a study app upload lecture PDFs, and the app's C# backend has already stored one on Claude Platform. The developer now wants a summary by pointing at the stored copy.

The Claude Files API supports this: a message can reference an uploaded file by ID. In the Anthropic C# SDK (`client.Files` needs 12.41.0 or later, no beta header), the user message holds a `DocumentBlockParam` whose source is a `FileDocumentSource`, followed by a text block with the instruction. Here `meta` is the `FileMetadata` that `client.Files.Upload` returned.

```csharp
var message = await client.Messages.Create(new MessageCreateParams
{
    Model = "claude-opus-5-6",
    MaxTokens = 1024,
    Messages =
    [
        new UserMessageParam
        {
            Content = new List<ContentBlockParam>
            {
                new DocumentBlockParam { Source = new FileDocumentSource { FileID = meta.ID } },
                new TextBlockParam { Text = "Summarize this document." },
            },
        },
    ],
});
```

The snippet needs `System.Collections.Generic` and `Anthropic.Models.Messages` imported.